**Where to find the complete terms after the May 1, 2024 changes**

A Claude Pro subscriber who wants the full text of Anthropic's May 1, 2024 terms changes will not find it in Anthropic's support article on the update, because that article gives just a high-level overview centered on subscriptions bought through an app. Anthropic encouraged users to read the whole revised document. That document is the updated Consumer Terms of Service.